Halfway through a refactor on a remote build server, Mei realizes that Claude needs to reach her team's GitHub. She would rather not abandon the conversation to set that up.

In the Claude Desktop Code tab, she can add connectors, which are MCP servers with a graphical setup flow, before or during a local or SSH session with a Claude account. She clicks **+** next to the prompt box and opens the connector directory from whichever entry the menu shows:

- **Add connectors**: select it.
- **Connectors**: select it, then **Browse connectors**.
- **Neither entry**: click **Plugins** in the sidebar, where the directory lists connectors and plugins together.